`The repository git config has a conditional include (includeIf)` is an error Claude Code can give when it creates a worktree, a separate git working directory for a session. Resolve it in three steps: move the settings that the `includeIf` pulls in directly into `.git/config`, delete the `includeIf`, and retry. An `includeIf` located in your global git config doesn't trigger the error.